**Q: Import from Claude for Government Web says "The account does not match your organization." Fix?**

You signed in with a different account or organization than the one the import expects. In Claude Desktop's import dialog, click **Sign in** again, and in the browser tab that handles the sign-in, use your work account.

This import copies your conversations, projects, and files from Claude for Government Web, the web app, into Claude Desktop connected to Claude for Government. For it to work, you must have had an account on the web app, and that account's work email address must match the one on your account in Claude Desktop. Check which address you enter in the browser before you continue.